**Decision guide: which scvi-tools setup call fits your data**

In scvi-tools, `setup_anndata()` registers data for the model. The data preparation reference of the scvi-tools skill in Anthropic's Bio-Research plugin shows a different call for each kind of dataset. In every AnnData example, `layer="counts"` names the layer of `adata` that holds raw counts.

**You have counts and nothing more to declare.** Use the basic SCVI call.

```python
scvi.model.SCVI.setup_anndata(adata, layer="counts")
```

**Your cells come from several batches.** Add `batch_key`, which points to a column in `adata.obs`.

```python
scvi.model.SCVI.setup_anndata(adata, layer="counts", batch_key="batch")
```

**You have cell type labels and plan to use scANVI.** Register through the `SCANVI` class and give `labels_key` the column with the labels.

```python
scvi.model.SCANVI.setup_anndata(
    adata,
    layer="counts",
    batch_key="batch",
    labels_key="cell_type"
)
```

**You have CITE-seq data, with RNA and protein.** The model is totalVI. RNA stays in `adata.X`, and the protein counts go into a separate matrix, a numpy array stored in `adata.obsm`.

```python
adata.obsm["protein_expression"] = protein_counts

scvi.model.TOTALVI.setup_anndata(
    adata,
    layer="counts",
    batch_key="batch",
    protein_expression_obsm_key="protein_expression"
)
```

**You have multiome RNA+ATAC data.** The model is MultiVI. The two modalities can sit in separate AnnData objects or in MuData. For MuData, the method is `setup_mudata`, and the raw-count argument is `rna_layer`.

```python
import mudata as md

mdata = md.read("multiome.h5mu")

scvi.model.MULTIVI.setup_mudata(
    mdata,
    rna_layer="counts",
    protein_layer=None,
    batch_key="batch",
    modalities={"rna": "rna", "accessibility": "atac"}
)
```